Delete Bundle Credential, the beta Claude API endpoint that removes a credential from a Claude Tag Bundle, lists two headers, and both are optional. `anthropic-version` is a string, and `anthropic-beta` is an array of AnthropicBeta values. The example request for the endpoint sets them as follows:

```
anthropic-version: 2026-10-21
anthropic-beta: experimental-claude-tag-2026-10-21
```